The legal-retention case is one of three narrow exceptions to customer-managed encryption keys (CMEK). Where the law requires Anthropic to retain records, for example material reported to NCMEC under 18 U.S.C. § 2258A, Anthropic may preserve those specific records under Anthropic-managed encryption instead of the customer's key. The remaining exceptions are exigent risk of serious harm and violations of Section D.4 of the Commercial Terms of Service or equivalent terms in another applicable agreement.